Datapack-builder, a skill in the investment-banking plugin of Anthropic's financial-services GitHub repository, lists professional formatting standards in the final delivery checklist for its data packs (standardized Excel workbooks of financial data). Headers are bold and left-aligned, numbers are right-aligned, and sub-items are indented by 2 spaces. Subtotals have a single underline above them and final totals have a double underline below them. The checklist also calls for frozen panes on headers, a consistent font throughout and minimal borders used only for structure.